**Questions and answers about MDN in the Claude marketplace**

*What is the marketplace entry called MDN?*
It is a connector for Claude. Its listing in the Claude marketplace calls it the official MDN Claude Connector.

*How many tools does the connector offer, and what are they called?*
There are three. Their exact names are `search`, `get-doc` and `get-compat`.

*Which material does it cover?*
The listing names two kinds of content from MDN: Browser Compatibility Data and web platform documentation.

*What can be done with that material?*
By the listing's account, the MDN Claude Connector supports both searching the content and retrieving it, and the listing describes this search and retrieval as up to date. The full description reads: "Official MDN Claude Connector: provides up-to-date search and retrieval of MDN’s web platform documentation and Browser Compatibility Data."

*Where can the connector be added to Claude?*
The listing at https://claude.com/marketplace/plugins/mdn has a link labeled "Add to Claude", which opens in a new tab. On that page, the link sits just below the short summary, "Search & retrieval of MDN docs & browser compat data".